**Stable or Latest in Claude Desktop: a decision guide**

Anthropic announced on November 17, 2026, that Claude Desktop lets eligible users pick between two release channels, which determine the builds the app receives. Three questions help decide between them.

*Do you want fixes as early as possible?* Latest is the channel for that. Anthropic describes it as delivering more frequent builds, with fixes and improvements arriving sooner than on Stable. If earlier delivery does not matter to you, no action is needed, since Stable is the default and Latest applies only to people who opt in.

*Can you accept a less dependable build?* Anthropic states that builds on Latest can be less reliable. Someone who prefers to avoid that risk can stay on Stable.

*Might you change your mind?* Leaving Latest carries a delay. Consider a user who tries Latest and then sets the channel back to Stable. Claude Desktop keeps running the Latest build it already has, and it continues to do so until a newer Stable release is published. Throughout that gap the user gets no Stable updates, including any security fixes. A brief trial of Latest can therefore leave the app without those updates for a while afterward.

A user who decides on Latest makes the change in the desktop app's settings, where the System page has a Release channel menu, and setting that menu to Latest opts the app in.